An IT administrator at a logistics firm keeps a wiki page titled "approved integrations" and asks engineers to stick to it when they connect their coding assistant to outside services. Nothing enforces the page, and he suspects some people have added others.

For Claude Code, the fitting tool is managed MCP configuration. MCP, the Model Context Protocol, is how Claude Code connects to external servers, and managed MCP configuration is the way an organization restricts which of those servers run. Reading a repository's `.mcp.json` would not settle his worry, since servers can also come from other scopes, claude.ai connectors and plugins. A second control is available too: Claude Code permissions can be configured for MCP servers.